**Q: Where's the Bedrock model access page? I need to turn on Claude for the Office add-in and can't find it.**

According to the `claude-for-msft-365-install` setup guide, AWS no longer has a per-model access page, and serverless models are enabled by default. Two one-time steps remain.

First, Anthropic models need a use-case form per account. Submitting it from an AWS Organization's management account covers its member accounts.

Second, each model is subscribed through AWS Marketplace the first time an identity with the `aws-marketplace:Subscribe`, `ViewSubscriptions` and `Unsubscribe` permissions invokes it in the account. The `ClaudeBedrockAccess` role that the add-in's users assume has none of these, so users cannot trigger the subscription. An admin who holds those permissions has to make the first call.